**Can you rank Claude configurations by cost without running them?**

Only partly. Given two configurations on the same Claude model, the one with higher effort can be expected to cost more, a pattern seen in all rows of two measured programs. Given two configurations on different model tiers, no such shortcut is safe, because the ranges of measured cost can overlap and a higher tier may come in under a lower one. The dependable half, cost rising with effort inside a row, is one of the regularities that the model × effort staircase walk uses.